The PHP LSP plugin for Claude Code brings six named features to `.php` files: code completion, signature help, go to definition, find all references, symbol search and real-time diagnostics. They come through Intelephense, the PHP language server that the plugin integrates into Claude Code, and the plugin's listing presents them as enabling intelligent PHP development.